The Usage page in the Claude Console, found at platform.claude.com/usage, gives a detailed breakdown of API usage along three dimensions: model, date/time, and API key. Its bar chart is interactive, and clicking into the bars brings up hour and minute granularity. Users with the Developer, Billing, or Admin role can see the page.